A graduate student has just finished installing Claude Code and is searching her applications menu for something to click. Her thesis analysis scripts sit in a folder on her laptop, and she wants help cleaning them up.

The installed tool starts from the command line. She opens a terminal in the project that she wants to work in, here the folder with her scripts, and types one word:

```bash
claude
```

Claude Code then opens an interactive session right in that terminal. For a different project next week, she opens a terminal in that project's folder and runs `claude` there. A guided walkthrough of a first session is available in the Claude Code quickstart, and people who would rather avoid the terminal can use Claude Code through the Desktop app.